**A progress view for workflow phases**

A progress view for a Claude Managed Agents workflow run needs events at two levels. At the phase level, a step lights up on `workflow_run.phase_started` and completes on `workflow_run.phase_ended`. At the run level, the view appears on `workflow_run.created`, switches between active and waiting on `workflow_run.status_running` and `workflow_run.status_idle`, and displays the `result` delivered with `workflow_run.status_ended`. It also needs an error state, for a run's error or a start the server refused, and both of those arrive as `workflow_run.error`.